**`kubectl delete sandboxwarmpools --all` and what follows it**

This command removes an environment's warm pools and opens the switch of a self-hosted Claude Managed Agents environment on GKE to Agent Sandbox `v1beta1`. The chart upgrade and a restart of the dispatcher and any egress gateway follow, all from the top directory of the server's release archive:

```bash
kubectl -n cma delete sandboxwarmpools --all
helm upgrade cma kubernetes/chart --namespace cma -f cma-values.yaml --wait
kubectl -n cma rollout restart deployment
```

Go further only once the upgrade succeeds. When a conflict on `.spec.replicas` is the sole failure, redo the step with `--force-conflicts` on `helm upgrade`.